A developer running a contract-drafting tool on the Claude API wants her company to hold the encryption key for what the app sends. Users paste clauses into chat, attach some documents directly to a request, and upload larger ones ahead of time. She wonders whether each path needs separate handling.

Customer-managed encryption keys (CMEK) on Claude Platform fit this goal, because they encrypt covered data with the customer's own key. Message content is covered. Files and attachments are covered too, and the route doesn't matter: a file sent inline with a request and a file uploaded with the Files API are both encrypted with her key. MCP and tool configuration is also encrypted with it. She can keep both attachment paths as they are, since CMEK covers each of them.